Jack Hutton of Amazon Q in Connect, the Claude-powered customer service assistant from Amazon Connect, made a prediction in Anthropic's case study. "Businesses will use generative AI, Q included, to tackle ambiguous and highly-fluid self-service use cases. This enables human agents to focus on complex issues that require expertise, enhancing customer satisfaction and employee development," he said.